# Migration checklist: from Amazon Bedrock to Claude Platform on AWS with adaptive thinking

Use this list when an application that relies on adaptive thinking (Claude deciding per request whether and how long to think) leaves Bedrock for Claude Platform on AWS.

**1. Identify the Bedrock variant you are leaving.** Amazon Bedrock offers adaptive thinking on Claude Fable 5.1 and 5, Mythos 5.1 and 5, Opus 5.5, 5, 4.8 and 4.7, Sonnet 5.5 and 5, and Haiku 5.5. Amazon Bedrock (bedrock-runtime) drops Claude Mythos 5 from that set and adds Claude Fable 5.2, Mythos 5.2, Opus 5.6, Opus 4.6, Sonnet 5.6 and Sonnet 4.6.

**2. Confirm that the destination lists your model.** Claude Platform on AWS covers Claude Fable 5.2, 5.1 and 5; Opus 5.6, 5.5, 5, 4.8, 4.7 and 4.6; Sonnet 5.6, 5.5, 5 and 4.6; and Haiku 5.5. Every Claude Mythos model is absent, so an application on Mythos needs a different model or platform for this feature.

**3. Pick the API.** Both Bedrock variants list adaptive thinking for the Messages API only. Claude Platform on AWS has it on the Messages API and on Managed Agents, with one model list for both. The Claude API and Claude Models on Google Cloud (Anthropic managed) also support the two APIs.

**4. Check how thinking gets switched on.** Managed Agents keeps adaptive thinking on at all times. The Messages API has it on by default, and where the default is off, the request must carry this value:

```json
{"thinking": {"type": "adaptive"}}
```

Sending it lets one request work on models that think by default and on models that think only when asked.